A machine learning engineer has a tool server whose evaluation call runs for a long time. She works in VS Code with Claude served through Vertex, and she wants a subagent, a helper that Claude delegates work to, to make that slow call.

Claude Code handles this with MCP tasks, which are long-running tool calls to an MCP server. Version 2.1.347 (December 14, 2026) added them in three more places: in forks, in subagents in VS Code and Claude Desktop, and in both of those apps on Bedrock, Vertex and Foundry. Her combination of VS Code, a subagent and Vertex involves two of those additions.

If she decides that she does not want MCP tasks, one environment variable turns them off:

```
CLAUDE_CODE_DISABLE_MCP_TASKS=1
```